"Can we switch it off now and back on tomorrow?" asks the founder of a flower delivery service, after the private key behind Claude's link to the order server leaked. For a Claude Enterprise MCP tunnel, the action that closes the connections is archiving, and it has no undo.

An Owner goes to **Organization settings > Tunnels**, opens the tunnel's three-dot menu, selects **Archive**, and then tells the engineer. Archiving is permanent, and the connectors have to be added again afterward with new URLs.

The tunnel's tokens survive archiving. Revoking them is a separate step for the Owner, skipped only for a tunnel whose banner said "This is a beta tunnel." If nothing but an Owner's account could be compromised, each tunnel is checked first, and only one with an unknown certificate or token gets archived.